Test fixtures for a podcast network's transcript collector include a Claude Code job launched away from any laptop, and the test expecting it in the cloud results keeps failing.

The expectation is wrong unless the job belongs to a project. Claude Code cloud sessions, including Claude Code cloud scheduled tasks, run on cloud infrastructure instead of the user's machine. The Compliance API still does not count them as remote sessions, except when they belong to a project in the new projects experience, whose coverage is in beta.

The remote session endpoints, `/v1/compliance/apps/sessions/remote`, return sessions from Cowork, Claude Tag, Claude Duet, and the new projects experience only, for Claude Enterprise organizations. The test should assert that a Claude Code cloud session outside such a project is absent.